The `user.tool_result` event has a narrow scope in Claude Managed Agents (beta): it applies only when the session's environment is `self_hosted`. In such a session, your integration is the party responsible for providing `agent_toolset` results, and this event is how they are supplied. The SDK helpers and the CLI take care of that step automatically.